Every 5 minutes, log lines containing both "could not check the claim's session" and "403 Forbidden" name sessions, after `session_id`, that were deleted or lost in a restore. Collect them before upgrading self-hosted Claude Managed Agents on Kubernetes from 0.16.0 or earlier, since that upgrade can permanently delete those sessions' `/workspace` volumes. If one you expect isn't listed, wait and try again. The lines come from each environment's dispatcher, the manager of its sandboxes, deployed as `cma-dispatcher`. Substitute each environment's namespace for `cma`:

```bash
kubectl -n cma logs deployment/cma-dispatcher --since=6m \
  | grep "could not check the claim's session" | grep "403 Forbidden"
```